Before building his first agent for tidying a code repository, a freelance developer named Tomás assumed he would have to write his own functions for running shell commands and editing files. He had half a wrapper finished.

Managed Agents already includes built-in agent tools for this work. In the `tools` array sent to the Claude API's Create Agent endpoint (`POST /v1/agents`), an entry with `type: "agent_toolset_20260401"` configures them, and it is the place to enable or disable groups of those tools. When one tool needs different treatment, the entry's optional `configs` array holds per-tool configuration overrides.

```json
{
  "tools": [
    {
      "type": "agent_toolset_20260401",
      "configs": [
        {"name": "bash", "enabled": true},
        {"name": "edit", "enabled": true}
      ]
    }
  ]
}
```

Tomás also sets the `anthropic-beta` header to include `managed-agents-2026-04-01`, which this beta endpoint requires.